An open item in a Claude Enterprise rollout plan is a decision that has not yet been made. For each one, the administrator writes down three things: what is blocking it, what it takes to unblock it, and a decide-by date. Listing an owner's name alone does not count as a plan. An open item that has none of the three entries marks the place where a rollout stalls.